A developer writing an MCP client cannot know in advance which event names a server offers or which arguments they accept. That information arrives only at runtime, from an `events/list` call, and typically the LLM steers what happens with it. To fit this pattern, the non-normative client SDK guidance of SEP-3415, the MCP Events Extension created 2026-10-05, has the SDK offer a dynamic subscription API.